**`VOYAGE_API_KEY` and Voyage AI setup**

`VOYAGE_API_KEY` is the environment variable that holds a developer's Voyage AI API key. Anthropic's Claude Cookbooks embeddings guide has the developer first sign up on Voyage AI's website (dash.voyageai.com), obtain the key, and then set the variable for convenience:

```bash
export VOYAGE_API_KEY="<your secret key>"
```

After that, text embeddings can be obtained in either of two ways: through the official `voyageai` Python package or through HTTP requests.